**Are all my sign-ins gone?**

Felix, a graduate student, connected several remote services to Claude Code through browser sign-ins. A request fails, and he is about to redo every one of them:

```text
Couldn't read the stored credentials for MCP server "<name>", so the request didn't run. Try again.
```

He can hold off. Claude Code keeps sign-ins for OAuth MCP servers in a credential store, and this message means it couldn't read that store, so the request to the server never ran. His stored sign-ins are unchanged.

A second form of the message ends with `If your Mac's keychain is locked, unlock it, then try again.` With either form, Felix should try again once the store can be read, and sign in again only if the server then asks him to.